# Lab exercise: remove a tool from a misbehaving agent, then bring it back

**Setup.** On a self-hosted Claude Managed Agents server, you paused `agent_local_011CYm1BLqPXpQRk5khsSXrs` and removed a tool from its configuration. Two sessions were started before the change.

**1. Confirm the state.** With the Python SDK, repeat this until `status.type` is `paused`:

```python
client = Anthropic()

agent = client.beta.agents.retrieve("agent_local_011CYm1BLqPXpQRk5khsSXrs")
print(agent.to_dict().get("status"))
```

Unpausing earlier lets a worker run an open tool call without any client message, or lets the agent answer an older message. Custom tool calls and calls awaiting approval can remain open even at `paused`.

**2. Fix the sessions.** Both sessions still have the removed tool, because a session keeps the tools that it started with. Update each session's tools while the agent is `paused`, or archive the session. Archiving can't be undone and can lose `/workspace`.

**3. Stop suspect sandboxes.** One that still runs can regain Git and gateway access. An interrupted call can also run again after the next message, in a sandbox with the same `/workspace`.

**4. Unpause.** The SDK and the `ant` CLI have no method for this, so use HTTP:

```bash
curl "$ANTHROPIC_BASE_URL/v1/agents/agent_local_011CYm1BLqPXpQRk5khsSXrs/unpause" \
  -sS \
  --fail-with-body \
  -X POST \
  -H "x-api-key: $ANTHROPIC_API_KEY" \
  -H "anthropic-version: 2026-10-21" \
  -H "anthropic-beta: managed-agents-2026-04-01"
```

Here `x-api-key` carries the server API key. With a single sign-on token, replace that header with `Authorization: Bearer $ANTHROPIC_AUTH_TOKEN`. Keep the address at `$ANTHROPIC_BASE_URL`, since a request to `https://api.anthropic.com` would hand your token or server key to Anthropic.

**Expected result.** The response is the agent, and its `status.type` is `active`.